The Claude Code VS Code extension, identified as `anthropic.claude-code`, provides inline diffs, @-mentions, plan review, and conversation history directly in the editor. It can also be installed in Cursor. To install it, search for "Claude Code" in the Extensions view (`Cmd+Shift+X` on Mac, `Ctrl+Shift+X` on Windows/Linux). Afterward, open the Command Palette (`Cmd+Shift+P` / `Ctrl+Shift+P`), type "Claude Code", and select **Open in New Tab**.